**My agent's process restarts every night, and the next session begins knowing nothing. How do I let Claude carry state from one session to the next?**

Use memory, the Claude API tool for state that has to persist across sessions and not only inside one conversation. Claude reads and writes files in a memory directory, `/memories`, and what it saves there survives process restarts. Memory is a client-side tool: Anthropic defines its name and schema, while your harness executes the calls and you implement the storage backend. Context editing and compaction won't solve this problem, since both manage context within a single session.